**Q: Any built-in way to fence in the shell commands Claude Code runs?**

Yes, sandbox mode. It's one of Claude Code's built-in security features, and it lets Bash commands run in a sandboxed environment that restricts two things: filesystem access and network access. That makes it a different control from the permissions system. Permission rules decide whether a tool call runs, is blocked, or asks for approval first, while the sandbox restricts what a Bash command can reach when it runs. If you use the sandbox's auto-allow mode, be aware that some removals of critical paths in inline scripts run without the approval that critical-path `rm` and `rmdir` commands otherwise need in the `default` permission mode.